The skill-creator skill, from Anthropic's claude-plugins-official repository, tells Claude how much care to put into revising a skill after user feedback. It says that "your thinking time is not the blocker" and that Claude should take its time and mull things over. The suggested method is to write a draft revision, look at it anew and improve it. Claude is also asked to do its best to get into the user's head and understand what they want and need.